After swapping in a new HTTP client library, a developer at a pet-care advice app finds that nothing in his safety tooling works. Listing cases fails, fetching flagged messages fails, and each call comes back as a 400.

When every single request to the Safety Cases API returns a 400 error, there are two things to verify, and both need checking. The first is the `anthropic-version` header, which each request has to send. A rewritten client is a good place to look for a dropped header, so he inspects an outgoing request to see whether it is present. The second is the Compliance API, which has to be turned on. If it is off, he follows the setup steps for the Compliance API to turn it on. Finding one problem doesn't rule out the other, so he confirms both before retrying.